A developer at a travel agency runs the servers behind an itinerary assistant and needs a fresh credential for its Claude Enterprise MCP tunnel. He is unsure whom to ask, or what to request.

The person to ask is an Owner of the organization, meaning someone with the Owner or Primary Owner role. In claude.ai, the Owner goes to **Organization settings > Tunnels** (https://claude.ai/admin-settings/tunnels), opens the tunnel's page, and creates a token under **Connect tokens**. The connect token is the credential that the tunnel client reads when it starts.

Every token needs a name of its own, so the Owner should include the date in it. The developer's request should also ask the Owner to send the token through a secrets manager, since it appears only once, and to leave the old token active for now.